`not read: too large` shows up in Claude Code after you `@` mention a file, and it means that the mention didn't read the file because of its size. The way around it is to ask Claude to read the file by its path, in place of relying on the `@` mention.